Claude Sonnet 3.7 (`claude-3-7-sonnet-20250219`) and Claude Haiku 3.5 (`claude-3-5-haiku-20241022`) were retired together on Feb 19, 2026. Claude Opus 3 (`claude-3-opus-20240229`) had gone earlier, on Jan 5, 2026, and Claude Haiku 3 (`claude-3-haiku-20240307`) followed on Apr 20, 2026. The dates are for the Claude API, Claude Platform on AWS, Claude Models on Google Cloud (Anthropic managed) and Microsoft Foundry. Amazon Bedrock and Google managed Google Cloud schedule retirements independently.